**Q: I keep mixing up `line_recommendation` and `line_bid_decision` on the claude-for-manufacturing intake form. What's the difference, and which one does the quote depend on?**

`line_recommendation` is `bid` or `no_bid` for one line alone. It is kept per line because lines in one RFQ (request for quote) often deserve different answers, and it may be null.

`line_bid_decision` is required and takes one of three values for the line: `draft`, `confirmed` or `declined`. Only an estimator moves it. This is the field that the quoting rule refers to: the `quote-build` skill quotes a line only when its `line_bid_decision` is not `declined`. In short, one field carries a suggestion for the line, and the other carries the estimator's decision.